A session in Claude Managed Agents is a single agent run, and it takes place inside an isolated container. Within that container, Claude has full access to the file system, can execute bash commands, and can search the web. The developer's application starts the session, and the work on the task happens in the container.